Kwame leaves Claude Code running overnight on a data-cleanup job with nobody watching. He set it up to keep retrying when requests come back with 429 or 529 errors. He also wants an upper bound on that waiting, and so far he has used an outside timer that kills the process.

The retrying comes from Claude Code's unattended retry mode, controlled by `CLAUDE_CODE_RETRY_WATCHDOG`, which waits out 429 errors and 529 (overloaded) errors. Claude Code 2.1.295 (October 8, 2026) added a companion environment variable, `CLAUDE_CODE_RETRY_WATCHDOG_MAX_WAIT_MS`, that limits how long this mode waits out those errors.

Kwame sets `CLAUDE_CODE_RETRY_WATCHDOG_MAX_WAIT_MS` in the job's environment next to `CLAUDE_CODE_RETRY_WATCHDOG`. The limit concerns unattended retry mode, so the two variables belong together on version 2.1.295 or later.